Wildcard certificates don't cover underscores, which is why route names on a Claude Enterprise MCP tunnel should use hyphens. As an example, a route called `docs_mcp` would become `docs-mcp`. After the rename is applied, the connector has a different URL and must be added with it. The proxy log symptom that leads to this repair is a `tls handshake failed` line that recurs with every request.